Automatic citing is the behavior of `search_result` blocks in the Claude Messages API after `citations.enabled` is set to `true`. These blocks hold content supplied by the developer, and it makes no difference whether a custom tool returned them or the user message contained them. Supported models such as claude-opus-5-6 need no special prompting: citations appear on the response text blocks that draw on the content. One exception applies, since a prompt asking for only JSON might yield few or no citations.